The `tres-upload-tx-header-validation` skill in the TRES Finance plugin for Claude Code gives four examples of correct display-name headers for a bulk transaction upload CSV, each paired with the rejected programmatic key. The header is `Organizational Wallet`, not `wallet_address`; `Participating Wallet`, not `third_party`; `Financial Action`, not `type`; and `Transaction Hash`, not `hash`.